**Hit what looks like a bug after updating the Claude Agent SDK. Where do I see what changed, and where do I report it?**

Both are on GitHub, with one repository per language. For the TypeScript SDK, go to `anthropics/claude-agent-sdk-typescript`; for the Python SDK, go to `anthropics/claude-agent-sdk-python`. Each repository has a changelog that lists SDK updates, bug fixes, and new features, so read that to see what changed. Bugs and other problems are reported as GitHub issues in the repository that matches your language:

* TypeScript: https://github.com/anthropics/claude-agent-sdk-typescript/issues
* Python: https://github.com/anthropics/claude-agent-sdk-python/issues